A user of Claude Desktop on third-party (3P) who wants to approve every search or fetch, Auto mode included, sets that tool to **Always ask**. Someone who wants Claude not to use it at all picks **Blocked**, while **Default** leaves prompting to the admin configuration and the permission mode. These values can only be stricter than what the administrator requires, and they apply in both the Claude and Code tabs. Set them from the message box via **+**, **Plugins**, **Connectors**, or on the **Web search** and **Web fetch** rows at **Plugins > Your plugins > Show all > Built-in tools**.